Hoping to sidestep a month of storage, the architect of a retail forecasting service proposes calling Claude Opus 5.6 through a cloud provider instead of the Claude API.

Changing platforms doesn't remove the rule. Claude Opus 5.6 is a Covered Model, which requires 30-day data retention unless the organization qualifies to use it with zero data retention. The requirement applies wherever Covered Models are offered. What changes is who holds the retained data:

* On the Claude API, including Claude Platform on AWS, Anthropic handles it.
* On Amazon Bedrock and Google Cloud's Agent Platform, it stays within the cloud provider's environment.

The two AWS options land on different sides, so the architect needs to name the exact one. For Amazon Bedrock or Google Cloud's Agent Platform, the enablement steps are in that platform's documentation.